**Reading `sandbox.csp.frameDomains` from `app.getHostCapabilities()`**

`app.getHostCapabilities()?.sandbox?.csp?.frameDomains` gives an MCP App view the list of origins that Claude allowed it to embed in an `<iframe>`. A view is one rendered instance of the app's UI in Claude. The view's own script reads the value, and it does so after `app.connect()` resolves.

```js
await app.connect();
const allowed = app.getHostCapabilities()?.sandbox?.csp?.frameDomains;
```

The result is what Claude reports as allowed, which can differ from what the server declared.